# Reviewer's comments on a proposal to adopt message threads

**Proposal under review:** move a tutoring chat to message threads, the beta feature in which the Claude Messages API keeps a conversation on the server so that later requests send only new messages. I support the change, but four claims need attention first.

> "Long sessions will feel more responsive."

Keep this, with tighter wording. The gains are small requests and a time to first token that remains lower and steadier while the conversation lengthens.

> "Smaller uploads will cut our bill and give us rate-limit headroom."

Remove this. Message threads change neither pricing nor rate limits, so the forecast should show no saving from the thread itself.

> "We can delete our prompt caching code, since the server already has the conversation."

Reverse this. A thread performs no caching on our behalf. We go on choosing cache breakpoints as we do today, and someone should check our placement against the caching limits that differ within a thread.

> "A student can leave for dinner and pick up the same thread afterwards."

Correct this. A thread expires once 5 minutes pass after its last request. Each response that the API stores resets that window, so a brisk exchange keeps the thread alive, while a long pause ends it. A student who spends a quarter of an hour on a problem set will return to an expired thread. The API deletes a thread within 1 hour of its last use, but that figure is a deletion limit and does not extend the 5 minutes. Storage is best-effort even inside the window.

**Requested addition:** describe how the service resumes after a pause. It has to send the full conversation from our own records in a new request with `"thread": {"type": "create"}`.